Why does a memory store request in Claude Managed Agents need an extra header? Memory stores, which let agents keep information from session to session, are still in beta. Claude Platform grants access to experimental features and new model capabilities ahead of their arrival in the standard API through a dedicated mechanism, the beta header, and memory store requests must include one: `agent-memory-2026-07-22` on the Claude API, Claude Platform on AWS and Claude Models on Google Cloud (Anthropic managed), or `managed-agents-2026-04-01` on Amazon Bedrock.